If uploaded files must be usable no matter which of the four Files API platforms a product ends up on, only one way of using them is listed everywhere. Managed Agents is missing on Microsoft Foundry (hosted on Anthropic). Citing a `file_id` in a request is Available there with all models, as it is on the Claude API, Claude Platform on AWS, and Claude Models on Google Cloud (Anthropic managed). The API that takes those requests is the Messages API.